Generating a marketing site, reporting on one business, looking up commands, planning a site launch, reviewing an account and onboarding a client each have a command in one Claude marketplace plugin. In that order, the commands are `/build-website`, `/business-report`, `/help`, `/launch-website`, `/my-account` and `/onboard-client`, and the plugin that lists them is SearchAtlas Toolkit.